A C# application can authenticate to Claude on Amazon Bedrock's `bedrock-runtime` endpoint with a bearer token instead of AWS credentials. With the Anthropic C# SDK, the token and the region travel together in one object given to `AnthropicBedrockClient`. That object is an `AnthropicBedrockApiTokenCredentials`.

```csharp
using Anthropic.Bedrock;
using Anthropic.Models.Messages;

var client = new AnthropicBedrockClient(
    new AnthropicBedrockApiTokenCredentials
    {
        BearerToken = "your-bearer-token",
        Region = "us-west-2",
    }
);

var response = await client.Messages.Create(new MessageCreateParams
{
    Model = "us.anthropic.claude-opus-4-6-v1",
    MaxTokens = 1024,
    Messages = [new() { Role = Role.User, Content = "Hello!" }],
});
```

Claude Opus 4.6, used above, needs the last major SDK version before API version `2026-10-21`.